Security and governance reviews came first, and a wider rollout of Claude across software engineering teams came after, at the wireless company profiled in Anthropic's article of December 17, 2026. People there also keep the key decisions: engineers validate code generated by AI, evaluate proposed fixes and determine what reaches production. The company where human expertise remains central in this way is T-Mobile.